Months ago, an engineer at a drone mapping company wrote shell scripts to create the AWS roles that let Anthropic write to an Amazon S3 bucket. The bucket is now being retired, and a colleague asks how to shut Anthropic out.

For customer-owned storage in Enterprise Frontier Safeguards (EFS), a beta feature of Claude Platform, access is removed by removing the bucket's IAM roles with the tool that created them. This team used its own tooling rather than CloudFormation or Terraform, so the job is to delete that bucket's IAM roles.

Timing matters more than method. The bucket first comes off every workspace and shows as **Draining**. The roles stay until the delete of the storage destination finishes or the Anthropic account team says to proceed. On Claude Platform on AWS, the bucket stays **Draining**, so plan to keep the access.